The Add Workspace To Service Account endpoint of the Claude API (`POST /v1/organizations/service_accounts/{service_account_id}/workspaces`) requires an OAuth access token carrying the `org:admin` scope. That token can come from either of two places: a workload identity federation rule, or this login command:

```bash
ant auth login --scope org:admin
```

Admin API keys are not accepted by this endpoint.